A product manager at an online auction house has been offered sample code as a starting point for a Windows video app. She asks whether any of it is fit to ship or whether it is only a demo.

The production quality review in the UI Integration Guide for Zoom Video SDK Windows, part of the partner-built Zoom plugin in Anthropic's knowledge-work-plugins repository, assessed four samples against production standards. It rated every one as Good and marked each production ready "Yes (with fixes)". The counts of issues differed slightly:

- Win32: 4 minor issues.
- C++/CLI Wrapper: 4 minor issues.
- WinForms: 3 minor issues.
- WPF: 4 minor issues.

The verdict is conditional on those fixes being made. A C# choice also involves two samples, because the guide says WinForms and WPF both require the C++/CLI wrapper, while Win32 uses the SDK directly.